The code execution container, where the Claude API's code execution tool runs Python 3.11 server-side, includes two practical groups of pre-installed libraries beyond data science, plotting and math.

- **File processing:** openpyxl, xlsxwriter, pillow, pypdf, pdfplumber, python-docx, python-pptx
- **Utilities:** tqdm, python-dateutil, pytz, sqlite3

Claude's code can use any of them right away. Packages outside the pre-installed set cannot be installed at runtime, as the container has no internet access.